`Setup` hooks in Claude Code have no ability to block. Whatever exit code the hook returns, execution carries on. The JSON output fields that hooks can normally return are thrown away for this event on every exit code, including `systemMessage`, `continue`, and `hookSpecificOutput.additionalContext`. The event itself fires on `claude --init-only`, `claude -p --init`, and `claude -p --maintenance`.